# Decision Guide: Four Choices Before Building a Zoom Meeting Bot

A meeting bot is a headless application that joins Zoom meetings as a participant. The meeting-bots guide in the Zoom plugin for Claude (partner-built, in anthropics/knowledge-work-plugins) settles several design questions in advance.

**Should the bot be seen?** A bot built with the Meeting SDK for Linux appears as a visible participant. If you need media access without a visible participant bot, the guide points to the zoom-rtms skill instead.

**Where will it run?** Choose Linux unless you have a reason not to. It is recommended for being headless and server-side, while Windows and macOS are rated possible but not typical.

**Who produces the recording?**

| What you need | Path to take |
|---|---|
| Audio/video files owned by the bot, or real-time AI processing | Meeting SDK Linux raw recording |
| Zoom-hosted MP4, M4A or transcript files after the meeting ends | Cloud recording settings, webhooks and the recordings REST API |

The first row carries a warning. Calling `StartRawRecording()` turns on the flow of raw media and does not yield a finished MP4 on its own. You remain responsible for saving the PCM audio and YUV video, or for post-processing them in your own pipeline.

**Whose meetings will it join?** A JWT, the signed token that authenticates the SDK, is needed in every case. For your own meetings, add a ZAK token. For external meetings the answer depends on the date: before Feb 2026 the JWT alone is listed, and after Feb 2026 the JWT must be accompanied by an OBF token.